**Q: Consultant here, with a separate Claude Platform workspace per client. Does `ant` have anything like contexts, or do I log out and back in all day?**

Anthropic's `ant` CLI calls them named profiles, and multi-workspace work means one profile per workspace, since a login token covers at most one workspace. Logging in under a new name creates the profile, so no separate creation step is needed.

```sh
# Opens an org/workspace picker in the browser
ant auth login --profile client-a

# Binds directly to a workspace and skips the picker
ant auth login --profile client-b --workspace-id wrkspc_01...
```

Use the first form when you want to choose from a list, and the second when you already have the workspace ID. Both forms create the profile if it doesn't exist yet.